**Q: Our authorization server doesn't support Resource Indicators, so my MCP client can skip the `resource` parameter, right?**

It can't. Under the Model Context Protocol (MCP) authorization specification, version 2026-07-28, MCP clients MUST include the `resource` parameter in both authorization requests and token requests. The parameter comes from RFC 8707, Resource Indicators, which binds a token to its intended audience, meaning the party that the token was issued for. You are right that this binding only takes effect when the authorization server supports the capability. The client requirement exists to enable both current and future adoption of Resource Indicators, so it is not conditional on what your authorization server supports today. Send `resource` in both requests, since including it in only one of them doesn't meet the rule.